# Planning memo: moving a Claude Managed Agents project to another platform

**Situation.** Our team built a coding agent with Claude Managed Agents on the Claude API. Its sessions run in cloud sandboxes, meaning that the environment (the sandbox configuration that each session references by ID) has `type: cloud`. We are weighing a move to one of the other supported platforms, and this memo lists what we checked.

**Destinations.** Besides the Claude API, cloud sandboxes are offered on Claude Platform on AWS and on Claude Models on Google Cloud (Anthropic managed). Either destination is possible for us.

**Release status.** All three platforms have the feature in beta. Cloud sandboxes are supported through the Managed Agents API, which is listed with the status Beta and with all models, and that one listing is shared by the Claude API, Claude Platform on AWS and Claude Models on Google Cloud (Anthropic managed). A move gives us neither a different status nor a different entry for models.

**Header.** The Managed Agents API requires the beta header value `managed-agents-2026-04-01` for cloud environments. We keep the string as a single constant so that the date portion is never retyped.

**HIPAA status, for the record.** Managed Agents is not eligible for HIPAA. The status applies to all Managed Agents sub-features, and cloud sandboxes are one of them, so no part of the product can supply HIPAA eligibility to a project that needs it. We copy the status into the memo so that the project sheet is complete.

**Outcome.** Availability, beta status and model coverage do not separate the three platforms, so the decision rests on other criteria.